A newsroom runs a headline-suggestion tool on Claude. Its bucket failed a check last week, and the developer who maintains the tool never heard about it. She wants to know whose inbox the warning would have gone to.

For customer-owned storage under Enterprise Frontier Safeguards (EFS, in beta), a failed check usually triggers an email from Anthropic. That includes buckets in **Draining**, the status for a bucket that a workspace used earlier but none uses now. The recipient depends on the platform:

- Ordinarily, the email goes to members of the organization who can manage encryption keys.
- On Claude Models on Google Cloud (Anthropic managed) and Claude Platform on AWS, it usually goes instead to the person who completed the organization's setup.

The developer can find out who holds that role and ask them to forward these messages. Anthropic usually sends the email, which is not a guarantee.